**Q: My understanding is that a Claude skill can carry more than instructions, things like company knowledge and actual scripts. Is that right?**

A: Yes. The skill-creator skill in Anthropic's financial-services repository lists four things that skills provide:

1. Specialized workflows, meaning multi-step procedures for specific domains.
2. Tool integrations, meaning instructions for working with specific file formats or APIs.
3. Domain expertise, meaning company-specific knowledge, schemas and business logic.
4. Bundled resources, meaning scripts, references and assets for complex and repetitive tasks.

The company knowledge you mention falls under domain expertise, and the scripts fall under bundled resources.